**I'm writing the change ticket for moving our Claude deployment in Microsoft Foundry to the other hosting option. Ops insists we'll have to swap the URL and the secrets. Are they right?**

Only in one of the two cases. Moving between Hosted on Azure and Hosted on Anthropic means creating a new deployment, and the answer depends on which Foundry resource holds it:

- **Same resource as the old deployment:** the endpoint URL stays as it is, and so does authentication. You change the deployment name passed in `model`.
- **A newly created resource:** the application's endpoint and credentials both have to be updated to point to that resource, along with the deployment name.

State the target resource in the ticket, since it decides whether ops has that work.